**The "Model deprecations" page**

"Model deprecations" is the Claude Platform page that lists lifecycle status and retirement commitments, and it covers every Claude model. It is located at https://platform.claude.com/docs/en/about-claude/model-deprecations. Claude Opus 5.5 illustrates both kinds of information: its status is Active (legacy), and its retirement is set for not sooner than September 22, 2027. The model was released on September 22, 2026.